Stefan works in JetBrains Rider and has to add a column and a footer to a DevExpress packing-slip layout. The layout lives in a designer code file, and he wants guidance on editing that file correctly.

The devexpress-visual-studio-rider-report-design skill, one of six in the Dx Reporting plugin on the Claude marketplace, addresses this work. It is described as an expert skill for creating and modifying DevExpress XtraReport layout code in Visual Studio and JetBrains Rider, so his IDE is one of the two it names. It covers writing and editing `*.Designer.cs` files, the `InitializeComponent` structure, bands (a report's sections) and controls. The plugin's listing also names safe `*.Designer.cs` edits among the things it covers. Stefan gets the skill through the listing's "Add to Claude" link.